A freelance consultant is scripting client deliverables in Python and has guessed at names such as "excel" and "powerpoint" for the file types he wants from Claude. He needs the exact identifiers.

Anthropic's document Skills, which let Claude create office files, are selected by a skill ID. The Claude Cookbook notebook "Claude Skills for financial applications" (October 15, 2025) uses three of them: `xlsx` for Excel workbooks, `pptx` for PowerPoint presentations and `pdf` for PDF documents. Each one is requested with `"type": "anthropic"` and `"version": "latest"`:

```python
excel_skill = [{"type": "anthropic", "skill_id": "xlsx", "version": "latest"}]
slides_skill = [{"type": "anthropic", "skill_id": "pptx", "version": "latest"}]
pdf_skill = [{"type": "anthropic", "skill_id": "pdf", "version": "latest"}]
```

A client workbook therefore calls for `xlsx`, a pitch deck for `pptx` and a formal report for `pdf`. The notebook requires an Anthropic API key and Anthropic SDK 2.0.0 or later.